**Q: I saw `passWord` with a capital W in some Zoom Meeting SDK Client View code and was about to "fix" it to all lowercase. It's a typo, isn't it?**

Leave it as it is. The Zoom Meeting SDK's Web Client View, the CDN-loaded integration that uses `ZoomMtg.*` callbacks, spells the parameter `passWord`, with a capital W. The Zoom plugin's Meeting SDK forum-questions reference (Anthropic's knowledge-work-plugins repository) includes confirming that exact casing in its checklist for web join failures and timeouts, such as "Join meeting failed" and "Joining meeting timeout". If a Client View join is failing, the spelling of this parameter is one of the items to verify.